**Can my agent keep the built-in tools, lose the web ones, and gain my MCP server's tools?**

*Python, `claude-opus-5-6`.*

Yes. In Claude Managed Agents (beta), include the `agent_toolset_20260401` entry, switch off `web_search` and `web_fetch` through its `configs`, and append the MCP tools as custom tools. With `mcp_session` an open MCP `ClientSession` and `client` an `AsyncAnthropic` authenticated by your Claude API key:

```python
def to_custom_tool(tool):
    return {
        "type": "custom",
        "name": tool.name,
        "description": tool.description or tool.name,
        "input_schema": cast(Any, tool.inputSchema),
    }


await mcp_session.initialize()
listed = await mcp_session.list_tools()
agent = await client.beta.agents.create(
    name="Internal tools agent",
    model="claude-opus-5-6",
    tools=[
        {
            "type": "agent_toolset_20260401",
            "configs": [
                {"name": "web_search", "enabled": False},
                {"name": "web_fetch", "enabled": False},
            ],
        },
        *[to_custom_tool(tool) for tool in listed.tools],
    ],
)
```

Import `Any` and `cast` from `typing`. Run this away from the worker host, and add a `permission_policy` to each wrapped tool, since custom tools default to `always_allow`.